# Troubleshooting: old objects are still in my EFS bucket

**Applies to:** a customer-owned Amazon S3 bucket used with Enterprise Frontier Safeguards (EFS, in beta).

**Symptom:** Objects or versions that Anthropic wrote remain in the bucket longer than you expected.

**Possible cause: the lifecycle rules haven't acted yet.** The bucket is versioned, so when Anthropic's maintenance role deletes an object, S3 only adds a delete marker and keeps the old version. The lifecycle rules permanently delete that version no sooner than 3 days afterward, and the marker goes after it.

**Possible cause: the objects are leftovers.** No lifecycle rule in the setup files deletes these three kinds:

- Under `slab/`, Anthropic searches each day's objects for ones to delete during a limited number of days only. Whatever it hasn't deleted by then stays.
- Under `slab-manifest/`, objects accumulate, since Anthropic's software never deletes them.
- Under `media/`, a write that was interrupted or repeated can leave objects that Anthropic has stopped tracking. They remain encrypted. A monthly cleanup looks for them but may leave them where they are.

**What to do while a workspace uses the bucket:** Leave the objects that Anthropic writes as they are, leftovers included. If keeping them isn't possible, contact your Anthropic account team.

**What to do when deleting the storage destination on Claude Platform:** This case is the exception. `slab/` and `media/` must be empty before the delete. Wait until a few days after the retention period ends for the last data sent, and delete nothing earlier. Then delete the objects remaining under those two prefixes without a version ID. Because old versions and delete markers also count, give the lifecycle rules at least 3 days after each delete to clear them.